Access Transparency events and the group made up of plugins, connectors, and connector requests have something in common under Anthropic's Compliance API: disabling the API blocks reading them only temporarily. For organizations enrolled in Access Transparency, the events are recorded throughout, and the Activity Feed returns them after the API is re-enabled. For plugins, connectors, and connector requests, keys regain Admin API read access with `read:compliance_org_data` at that point too.